# Decision guide: which lever changes speed and cost on Claude Haiku 5.5?

Classification, routing, extraction and subagent tasks run at high volume and are sensitive to latency, and Claude Haiku 5.5 is designed for that work. Several settings on the Claude API affect what such a pipeline spends.

**Responses take longer or cost more than the task justifies.** Set the `effort` parameter. Adaptive thinking, where Claude Haiku 5.5 determines when and how much to think, is active by default, and `effort` is the better way to balance quality against speed and cost. Sending `thinking: {"type": "disabled"}` turns thinking off, but that option applies only at `high` effort or below.

**A short instruction prompt repeats on every call.** Set `cache_control` on it. Claude Haiku 5.5 caches prompts from 512 tokens upward, whereas Claude Haiku 4.5 required 4,096. A 1,200-token routing prompt that was too short before now qualifies.

**Documents were being split to fit the context window.** The window on Claude Haiku 5.5 holds 1M tokens, compared with 200k on Claude Haiku 4.5, and output can reach 128k tokens instead of 64k. Before merging chunks into one request, check long context pricing, because long prompts are billed at higher prices.

**The budget was calculated on Claude Haiku 4.5.** Measure again. Claude Haiku 5.5 uses the newer tokenizer found in Claude 4.7 and later models, and unchanged text comes out at approximately 30 percent more tokens. A prompt that counted 2,000 tokens would land near 2,600. Recount prompts, then revisit both `max_tokens` and the cost estimate.